**Q: Isn't the highest effort level always the best choice with Claude? Why would I ever go lower?**

Higher levels spend more tokens, and many tasks don't need them. The effort parameter (`output_config.effort` in the Claude Messages API) should match the job. For simple or speed-sensitive work, `low` can significantly cut both response time and cost. Agentic coding and complex reasoning are where higher levels pay off.

The top level can also be a poor trade: on Claude Opus 4.7, `max` adds significant cost for relatively small quality gains on most workloads. An app with a quick lookup feature and a multistep coding agent would reasonably run the first at `low` and the second higher, then confirm both choices by testing.